**I assumed that every safety classifier pass over our traffic would log an `anthropic_access` event. We send lots of requests and see none. Is something broken?**

That assumption is mistaken, and a quiet feed alone doesn't indicate a fault. In Access Transparency on Claude Platform, `anthropic_access` events stand for human access by Anthropic personnel. Model serving, safety classifiers and abuse-detection pipelines process your content as part of normal operation, and none of them generates an `anthropic_access` event.

Anthropic's automated safety systems work inside a secured pipeline that has no interactive human access, so there is no human view to report. Automated processing can initiate just one kind of event, a `cmek_preserve` preservation record. An `anthropic_access` activity appears in your Compliance API Activity Feed when an Anthropic employee views your retained covered content.